**When the model's output is a vector drawing**

A model under evaluation may write SVG, and a custom page from the `claude-api` skill's eval or hillclimb tooling may need to display the drawing. Such pages are meant to be local and inert: nothing read from disk, model output included, is allowed to become part of the page's markup. For SVG written by a model, that leaves one permitted form of display, which is as an image in an `<img>` element.